**Case study: allocating $200 of measuring budget for a Claude API workload**

Priya has an eval for a ticket-summarizing service built on the Claude API and approval to spend $200 weighing speed changes on it. The dollar amounts here are illustrative.

Her first figure comes from token counts in the service's logs and the current Models Overview and Pricing documentation. She reports it as an estimated range. Once the baseline (the current setup) has run, she swaps in its measured cost per request and notes that dollars, not minutes, bind. She will re-price after every stage from what it cost.

Next she prices the final re-run: one fresh full pass, plus two rounds of removing each kept change once. It comes to $70, which she holds back. The whole plan needs more than the remaining $130, so she trims the plan and leaves the reserve intact.

The $130 is spent in a fixed order until it is gone:

1. Single-request, log and count measurements, beginning with caching.
2. The quick first pass over the model configurations (combinations of model, effort and thinking).
3. The first full pass of the configurations still in.
4. Their later passes.
5. Changes measured alone on the eval, largest expected saving first.
6. Combinations of changes.

Input tokens dominate the cost of each run in her workload, so caching at step 1 also lowers the price of later runs. When a pass looks too expensive, she runs fewer tasks and keeps the baseline running side by side, since it is never dropped.

Had the budget been too small to reach a final re-run, she would have said so at the start and reported directions with rough sizes: which are solid, which are hints, and the cost of settling each.